**Q:** My pilot user signed in to Claude Code through our Claude for Government gateway and says it "seems fine." I'd like something firmer than that. What can I have her look at?

**A:** Have her run `/status` inside Claude Code after sign-in and read you three fields. **API provider** should read **Cloud gateway**. **Gateway URL** should show your agency's gateway address, the value you deployed as `forceLoginGatewayUrl` in the managed settings. **Setting sources** should list **Enterprise managed settings (remote)**. Note that `/status` is typed at the Claude Code prompt, unlike `claude doctor`, which runs in a terminal before sign-in. Run the check as an ordinary user on your test device before the wider rollout. Claude Code for Claude for Government is in early access.